"Who was signed in when the shift planner changed?" asks the manager of one branch in a fitness club chain. The branch's developer holds a Compliance API key restricted to that single organization and assumes that sign-in events need the parent organization's key.

Starting December 8, 2026, Compliance API keys restricted to one organization could read more of the Activity Feed: sign-ins, sign-outs, and changes to the parent organization's security settings. The branch key can therefore serve this lookup. The change reached parent organizations gradually, so a key that doesn't return these activities may belong to a parent organization that the rollout hasn't reached yet. Keys for the parent organization kept returning the same activities as before. A page can hold fewer than `limit` activities, so the developer keeps paging until `has_more` is `false`.